Code that processes several activity types from Anthropic's Compliance API (`GET /v1/compliance/activities`) can handle a set of common fields in one place. Activities such as `claude_user_role_updated`, `user_consent_recorded`, `two_step_verification_method_added` and `tunnel_token_rotated` may omit `id` and `created_at`, and may omit or return null for `organization_id` and `organization_uuid`. One shared field is required on each of them and comes in multiple shapes, among them `UserActor`, `APIActor` and `UnauthenticatedUserActor`. That required field is `actor`.